**Sharing a CMEK key with a second workspace**

*Our KMS key policy names specific workspaces. A new team needs a workspace on the same key. I figured I'd update the policy first and create the workspace afterwards?*

Reverse that order. On Claude Platform on AWS, a workspace receives its compartment ID and ARN only when it's created, and your customer-managed encryption key (CMEK) policy needs them.

1. Create the workspace without the key, unless it exists already.
2. Edit the policy, adding the workspace to every list present: compartment ID in the `StringEquals` entry, ARN in each `aws:SourceArn` array.
3. Attach the key on the Claude Console's Data retention page.

Keep already attached workspaces listed. A workspace ARN looks like this, where `<WORKSPACE_ID>` starts with `wrkspc_`:

```text
arn:aws:aws-external-anthropic:<REGION>:<AWS_ACCOUNT_ID>:workspace/<WORKSPACE_ID>
```